**Does my Python client have to run built-in and MCP tools for Managed Agents?**

No. In Anthropic's Python reference tool loop for Claude Managed Agents (beta), the client's whole job for a built-in or MCP call is the approval prompt, and only while that call's permission state is `ask`. An allowed built-in call (`agent.tool_use`) or MCP call (`agent.mcp_tool_use`) gets no client task. Client-side execution is reserved for events of type `agent.custom_tool_use`. The loop requires `anthropic` 2.19.0+ on Python 3.11+, and it records all three types:

```python
case "agent.custom_tool_use" | "agent.tool_use" | "agent.mcp_tool_use":
    calls[event.id] = event
```